**We're on Legacy ZDR. What happens to a workspace when we give it our own storage bucket, and can we reuse an existing workspace?**

Through the Admin API, attaching your bucket to a workspace on Legacy Zero Data Retention (ZDR) moves that workspace to Enterprise Frontier Safeguards (EFS), which is in beta. The attach may fail with a `message` saying the workspace can't move to your own storage. In that case, create a new workspace with the bucket attached from the start, by sending the same `inference_data_privacy` settings in the Create Workspace request.

For the Claude Console on Claude Platform on AWS, an organization with a Legacy ZDR arrangement uses a new workspace. Select the **Enterprise Frontier Safeguards** card and your bucket while you're creating it.